`connector_display_name`, a readable label for rows whose `connector_name` is an opaque id, can be null in Get Connector Usage results (`GET /v1/organizations/analytics/connectors`, a beta Claude API endpoint for Claude Enterprise organizations with a `read:analytics` key). Null occurs in three cases: `connector_name` is already readable, the id cannot be resolved to one of the organization's connectors, or display-name resolution is not enabled for the organization. Display names are not unique. The same connector's claude.ai usage can also show up on a separate row whose `connector_name` is readable.